A timer started when a Claude API response finishes can fire too late to save the prompt cache, because the 5-minute lifetime has been running since the request began. If the entry lapses, the following call pays the cache write price to store the prefix again, and this holds even when that call was meant only as a refresh. Anchor the timer to the previous request's start time instead. Send the keep-alive request no more than 4 minutes after that point, repeat at 4-minute intervals, and stop when a new turn comes in or the session closes.